The Model Context Protocol (MCP) Antitrust Policy took effect on September 29, 2025. It is written for participants in and contributors to the MCP project, and its scope is defined by where competitors might meet. It applies to MCP meetings, to working groups, to interest groups, and to any other project forum where competitors may be present.